If you want a few colleagues (or, on Enterprise plans, a group) to use your Claude skill while you stay in control of it, share the skill; this works in chat and in Cowork alike. If you want it to reach the whole organization, and accept that the organization takes it over, submit it to the organization's library, which is called publishing. Both options exist on Team and Enterprise plans.